**Share button greyed out in Claude Code: "Sharing is disabled by your organization." Fix?**

An Owner of your organization has to change a setting. Ask them to open **Organization settings > Data and privacy** at claude.ai/admin-settings/data-privacy-controls and turn on **Share cloud sessions**. The dimmed **Share** button with that message means the organization has session sharing switched off.

There is one exception: under some compliance configurations, Claude Code sessions can't be shared even when **Share cloud sessions** is on. If an Owner has enabled the setting and sharing remains unavailable, such a configuration may be the reason.